The Claude 4 Invite Contest let entries build up over its entire 10-day duration, with a maximum of 100 entries. Participants earned one entry for each unique new user who signed up for Claude through their referral link and sent at least one message. The more successful referrals a participant had, the better the chance of receiving the prize, four months of the Max plan.